**Worked example: stepping away from a Claude Code session**

A developer uses Claude Code 2.1.111, Anthropic's agentic coding tool, through Bedrock and asks it to plan a fix for an authentication race. A second developer on the team has Remote Control set up for mobile and web access.

*The plan file.* Since 2.1.111, plan files are named after the user's prompt instead of purely random words. A name in the new style looks like `fix-auth-race-snug-otter.md`. The same release suggests the nearest subcommand after a near-miss typo, so `claude udpate` produces "Did you mean `claude update`?".

*Looking around the project.* Claude lists the TypeScript files:

```bash
ls *.ts
```

No permission prompt appears, because 2.1.111 stopped prompting for read-only bash commands with glob patterns. Commands beginning with `cd <project-dir> &&` got the same treatment.

*Coming back.* Session recap provides context when a user returns to a session. Version 2.1.110 enabled it for users with telemetry disabled, a group covering Bedrock, Vertex, Foundry and `DISABLE_TELEMETRY`, so the first developer is included. To turn it off, they can use `/config` or set `CLAUDE_CODE_ENABLE_AWAY_SUMMARY=0`.

*On the phone.* The second developer has enabled both Remote Control and the "Push when Claude decides" config. With both on, the push notification tool from 2.1.110 lets Claude send mobile push notifications. From the mobile or web client, `/context`, `/exit` and `/reload-plugins` also work as of that release.